# Who does what: dividing an MCP tunnel rollout among four teams

Bringing up an MCP tunnel on Claude Platform (research preview) touches several groups. The tunnel lets Claude reach private Model Context Protocol (MCP) servers through a tunnel stack, meaning Cloudflare's cloudflared connector plus Anthropic's proxy. One workable split follows.

**Infrastructure** provides somewhere to run the stack: a Kubernetes cluster, or a VM with Docker and Docker Compose. This team also picks how the tunnel gets created. The Claude Console and the API both work, and the Helm chart's setup hook can create it during install.

**Identity** prepares programmatic access, the recommended way to authenticate to the Tunnels API, which is configured through Workload Identity Federation at tunnel creation. The checklist has three items: someone with permission to manage federation rules, a registered OIDC issuer, and a federation rule carrying the `workspace:manage_tunnels` scope.

**Networking** opens three outbound paths:

- The setup component reaches `api.anthropic.com` on 443 TCP for provisioning and for token rotation.
- cloudflared reaches the tunnel edge at `198.41.192.0/19` and `2606:4700:a0::/44` on port 7844, TCP and UDP, at runtime. Its connections are outbound-only.
- The proxy reaches the upstream MCP servers at runtime, on the ports and protocols configured for them.

**Server owners** keep at least one MCP server running in the private network and configure OAuth on every server exposed. OAuth is one of three independent security layers, the one that stops authenticated tunnel traffic from using MCP tools without authorization. The outer layer, mTLS with IP validation between Anthropic and the transport provider, blocks unauthorized clients from reaching the tunnel but does not replace OAuth. Inner TLS, the remaining layer, protects payloads from inspection in transit.